**`<pick-a-strong-server-api-key>` blocks the upgrade**

`<pick-a-strong-server-api-key>` is a publicly known sample value, not a secret. If self-hosted Claude Managed Agents uses it as the server API key and you upgrade from 0.17.0 or earlier, the new release refuses to start. Do the replacement on the release that is currently running, at a moment when no session is running. Once the servers have restarted, a client that keeps sending the sample value gets a `401` error.